"A connected badge is not data." A payroll system can appear connected and report that it has employees while returning none of them, and in that case Claude declines to stage a run from it, tells the owner it is not delivering, and works from a spreadsheet instead. The same route serves owners who have no connector at all: an uploaded spreadsheet becomes a validated run sheet by design. Both rules come from the payroll-prep skill in Anthropic's small-business plugin.